# Decision Guide: When the Cease-Desist Skill Holds Off Drafting

The send mode of `/ip-legal:cease-desist`, part of the `ip-legal` plugin in Anthropic's `claude-for-legal` repository, instructs Claude to stop short of drafting a cease-and-desist (C&D) letter in several situations. The practice profile mentioned here is the file that stores a team's enforcement posture and approval matrix. Counterparty diligence is the research on the recipient that the skill presents before any draft.

**Do the facts call for a different instrument?** The profile's entries `When we send a C&D`, `When we send a soft letter first` and `When we just file` settle this. If the pattern matches a soft letter or a direct filing, Claude flags it and asks whether the user still wants a C&D or prefers the alternative. A conservative posture setting shapes the letter itself: soft letter framing, a "we'd like to discuss" opening, a longer deadline or no hard one, and muted or absent consequence language.

**Is a critical diligence item unanswerable?** Examples are an entity that cannot be confirmed, or a counterparty of unknown size that is on no public register. Claude says so, in the skill's wording (OC is outside counsel): "I can't confirm [entity / size / counsel] from available sources. Do you have this, or should we pause until a paralegal or OC runs the confirmation?"

**Did diligence hit an automatic escalation?** A customer, a bigger counterparty, a patent matter or a press-attracting matter may be on the profile's list. The named approver must then sign off on going forward before anything is drafted.

**Has the user engaged with the diligence?** A blank "ok" is considered worse than no confirmation. The prescribed response is: "Before I draft — anything in the diligence that changes the calculus? Size, prior litigation, their counsel, relationship?"